# Worked example: in-app AWS sign-in for Claude Desktop on 3P with Amazon Bedrock

An administrator rolls out Claude Desktop on 3P to staff who have no AWS CLI. Inference runs on Amazon Bedrock in `us-west-2`, and the company's IAM Identity Center instance has its home in `us-east-1`. In-app AWS sign-in fits, because users authenticate through IAM Identity Center from the app.

In the **Bedrock credentials** card of the in-app configuration window, she picks **Interactive sign-in** as the **Credential kind** and enters these values:

| Field | Key | Value |
| - | - | - |
| AWS region | `inferenceBedrockRegion` | `us-west-2` |
| AWS SSO start URL | `inferenceBedrockSsoStartUrl` | `https://d-xxxxxxxxxx.awsapps.com/start` |
| AWS SSO region | `inferenceBedrockSsoRegion` | `us-east-1` |
| AWS SSO account ID | `inferenceBedrockSsoAccountId` | `123456789012` |
| AWS SSO role name | `inferenceBedrockSsoRoleName` | `BedrockInference` |

She leaves **Bedrock base URL** and **Bedrock service tier** empty, since both are optional.

Two regions appear because they answer separate questions. `inferenceBedrockRegion` (string, since version 1.2581.0) locates the Bedrock runtime endpoint. `inferenceBedrockSsoRegion` (string, since 1.6259.0) names the IAM Identity Center home region.

The start URL, a string key since 1.6259.0, is what enables in-app sign-in without the AWS CLI, and it is set together with the other three SSO fields. The account ID, also a string since 1.6259.0, is the 12-digit AWS account assigned to users in IAM Identity Center.

After adding a **Model list** entry under **Models**, she clicks **Export**. Macs take a `.mobileconfig` file and Windows devices take a `.reg` file, and she deploys each with MDM (mobile device management).